# Worked example: a long-lived worker with a custom toolset

Suppose you want your own poller process for a self-hosted managed-agent environment, with `grep` removed and a URL-fetching tool added. The Anthropic Python SDK's `client.beta.environments.work.worker(...)` handles this, as shown in the Modal demo's README in anthropics/claude-quickstarts.

Start with the tools. The worker accepts the same tool type as `client.beta.messages.tool_runner`, and its `tools` argument takes a factory function, not a fixed list. The SDK calls the factory once for each claimed session and passes in that session's `AgentToolContext`.

```python
import asyncio, os
from anthropic import AsyncAnthropic
from anthropic.lib.tools import beta_async_tool
from anthropic.lib.tools.agent_toolset import AgentToolContext, beta_agent_toolset_20260401

@beta_async_tool
async def fetch_url(url: str) -> str: ...

def tools(env: AgentToolContext):
    # drop grep, add a custom tool
    return [t for t in beta_agent_toolset_20260401(env) if t.name != "grep"] + [fetch_url]

environment_key = os.environ["ANTHROPIC_ENVIRONMENT_KEY"]

async def main() -> None:
    async with AsyncAnthropic(auth_token=environment_key) as client:
        await client.beta.environments.work.worker(
            environment_id=os.environ["ANTHROPIC_ENVIRONMENT_ID"],
            environment_key=environment_key,
            workdir="/workspace",
            tools=tools,
        ).run()

asyncio.run(main())
```

Here `beta_agent_toolset_20260401(env)` supplies the defaults, the comprehension filters one out, and `fetch_url` is a stub whose body you would write.

Calling `.run()` starts the long-lived form. The worker polls, prepares the workdir, downloads the session agent's skills, runs tools while heartbeating the work-item lease, force-stops on exit, and loops.

When another process has already claimed the work, `.handle_item()` is the form to use. It reads the `ANTHROPIC_*` env vars and services that single item. The Modal demo's `sandbox_runner.py` works this way inside each Sandbox, and the Daytona demo in the same repository ships an identical copy of that file.